**Why a new session-keeping policy needs the users' other settings**

Placing a new policy first for a set of Claude Desktop on third-party (3P) users means that their previous policy is no longer applied under the default behavior: the first match wins, and gaps are filled from the catch-all. Any other settings they rely on must be copied into the new policy. Keeping sessions for everyone works differently. The catch-all stays in last position with `3650` for `chatSessionRetentionDays`, `codeSessionRetentionDays`, and `coworkSessionRetentionDays` (the older name for `taskSessionRetentionDays`), and each policy that sets one of them gets `3650` for all three. These are the matching rules of a Claude apps gateway.